# Troubleshooting: Claude Code uses the gateway, but my claude.ai limits still apply

**Symptom.** A developer has pointed Claude Code at the company gateway, the proxy that sits between Claude Code and the model provider. Requests do pass through the gateway, yet the developer runs into the usage limits of their claude.ai subscription, and the usage is billed under that subscription.

**Typical configuration.** The developer has a saved claude.ai login, and the only gateway setting is the address:

```bash
export ANTHROPIC_BASE_URL="https://gateway.example.com"
```

**Cause.** When `ANTHROPIC_BASE_URL` is set alone, with neither a gateway credential nor a company sign-in, Claude Code keeps the saved claude.ai login as the active credential. Requests travel through the gateway, while the subscription's usage limits and billing remain in force.

**Background.** A gateway setup has two kinds of credential. The developer credential belongs to one person and is issued by the gateway or obtained through a company sign-in. It proves the developer's identity to the gateway and attributes their activity in usage tracking. The provider credential stays with the gateway, which uses it to call the organization's provider account. In the configuration above, the developer credential is the missing piece.

**Fix.** If the organization is supposed to pay, connect Claude Code with a gateway credential. Usage then goes to the organization's provider account at API rates, and the developer's claude.ai subscription is neither used nor charged.

| Setup | Routed through gateway? | Billing |
|---|---|---|
| Gateway credential | Yes | Organization's provider account, at API rates |
| `ANTHROPIC_BASE_URL` only, with a saved claude.ai login | Yes | The subscription, with its usage limits |